**Whose spending counts toward a multiagent cap?**

When several threads run inside one Claude Managed Agents session, possibly on different models, all of their costs go into a single total. A thread's usage is valued at the public list rates of whichever model serves it, and consulting the advisor adds cost at the advisor model's own rates. You cannot limit one thread separately from the others, because per-thread caps do not exist. The only ceiling on that combined total is the session budget, a beta feature that all threads share.